**Deciding how to parse what an MCP server returns**

One resource on a Model Context Protocol (MCP) server may hold JSON while another holds plain text, and a client that handled both the same way would not parse them appropriately. The MCP client therefore needs a signal that tells it which kind of content has arrived. That signal is the MIME type included as metadata with the resource data, which a Python client reads from the attribute below, where `resource` is the first element of the response's `contents` list.

```python
resource.mimeType
```